# Design note: keeping requests inside a boundary in the Claude apps gateway

The Claude apps gateway can list several upstreams (inference destinations) in `gateway.yaml`, and a request can move from one to another. A Bedrock upstream with `assume_role` (Claude Code v2.1.281 or later) signs requests with a role that can be in another AWS account. Several controls decide what crosses that boundary.

**Failure path.** When STS refuses or can't be reached, the gateway does not fall back to that upstream's own credentials. It logs the STS error with what to check and tries the next upstream. A later upstream without `assume_role` would then serve the request with its own credentials, so list one only deliberately.

**Pinning a model.** A custom id whose `upstream_model` map names only one upstream makes the gateway skip all the others:

```yaml
models:
  - id: restricted-claude-opus-4-8
    upstream_model:
      bedrock-isolated: us.anthropic.claude-opus-4-8
```

Neither the request nor the token count for an aborted request can fail over to another account.

**Built-in model names.** These can still reach the `assume_role` upstream and are signed with the same role. Put the upstream last unless its account should serve those models too.

**People.** With no `groups` list, every developer the gateway admits can use the upstream. `availableModels` in a `managed` policy limits the models a developer can use.

**GovCloud.** With upstreams both inside and outside AWS GovCloud (US), a whole conversation can go outside without notice. Give every upstream a `groups` list, and keep each developer's groups entirely on inside upstreams or entirely on outside ones. That control requires v2.1.314 or later on the gateway server.